**Chat and Cowork unified setting and app tool testing**

**Chat and Cowork unified** is a setting in **Organization settings > Capabilities** on Claude's Team and Enterprise plans. An Owner or Primary Owner uses it to control the unified Claude experience, which combines chat and Cowork. The setting matters to MCP App developers because app tools, which a view registers so that Claude can change what the app displays, should be tested in Claude on the web, in a conversation that has the unified experience.